A Claude Managed Agents (beta) session that is in the `running` status from creation, without any follow-up request, results from a create call that carried opening events. Those events go in `initial_events`, and a non-empty list launches the agent loop within that same call. Sending `[]` doesn't trigger this, because it is treated as if the field were absent, and the session then needs a user event to start work.